An organization that wants to run Claude Code on Amazon Bedrock, Google Cloud, or Microsoft Foundry, and to manage that deployment on its own cloud provider, has a dedicated tool for the job. The tool is a control plane, the layer that handles management of the deployment, and the organization hosts it itself. Anthropic calls it the Claude apps gateway.